An audiobook producer's engineer wrote her own routine to download the agent's skills into each sandbox. Since then the agent can't start a loudness-checking program that ships inside one of them, although it ran fine under the prebuilt worker. In self-hosted sandboxes for Claude Managed Agents (beta), skills can include executables that the agent runs directly, and a skill bundle records their executable permissions. The `ant` CLI worker and the SDK workers preserve those recorded permissions when they extract a bundle into `<workdir>/skills/<name>/`. A do-it-yourself download gets no such handling. She has two options: add a step to her routine that sets the executable permissions, or let a CLI or SDK worker download and extract the skills again.